The "what not to do" list in report-builder, a skill in Anthropic's Small Business plugin, includes three rules about getting a report started. Claude should not interview the owner about a report they already defined, and so checks `saved_reports.md` first, every time. It should not ask permission to pull data, because the skill was invoked and should simply run. It should not treat "no connectors" as a blocker, since building the report from a CSV export is a first-class mode.